**The per-round artifact snapshot (`vN/skill.md`)**

`vN/skill.md` is an example of the artifact snapshot that each round of the `/claude-api hillclimb` loop saves in its directory, `vN/`. The snapshot is the full artifact as it stands after the round's change: the system prompt, the skill file, or whatever else in the Claude-powered app is being iterated on. It is saved in addition to the round's diff, and it lets the round be inspected on its own without replaying patches.